**Switching on Claude Code telemetry and picking exporters**

Dalia is a site reliability engineer whose team already charts everything with Prometheus. She wants Claude Code numbers on the same dashboards, and for now she has no use for individual events.

Claude Code's OpenTelemetry export fits, and it starts with one switch: `CLAUDE_CODE_ENABLE_TELEMETRY=1`. She then chooses exporters, the settings that decide how each kind of data leaves Claude Code. Both are optional, so she configures only what she needs.

- `OTEL_METRICS_EXPORTER` accepts `otlp`, `prometheus`, `console`, or `none`.
- `OTEL_LOGS_EXPORTER` accepts `otlp`, `console`, or `none`.

Note that `prometheus` is an option for metrics only. Dalia's setup is short:

```bash
export CLAUDE_CODE_ENABLE_TELEMETRY=1
export OTEL_METRICS_EXPORTER=prometheus
claude
```

If she later wants events too, she can add `OTEL_LOGS_EXPORTER` with `otlp` or `console`.